**Q: npm command for the TypeScript SDK for Anthropic-managed Claude on Google Cloud?**

```bash
npm install @anthropic-ai/google-cloud-sdk
```

That installs the Anthropic SDK for Claude Models on Google Cloud (Anthropic managed), the TypeScript library for the first-party Claude API served through Google Cloud. Once it is installed, you import the `AnthropicGoogleCloud` client class from `@anthropic-ai/google-cloud-sdk`.

Check the package name before you run the command, because two other Anthropic packages have similar names and different targets. `@anthropic-ai/vertex-sdk` is for the `:rawPredict` publisher-model API, and `@anthropic-ai/sdk` is for the direct Claude API at api.anthropic.com.